A research lab's IT lead wants Claude to install Python and JavaScript libraries from its shell without her typing each registry's hostname, but she first wants to know exactly what she is opening. In Claude Desktop on third-party (3P), version 20.3155.0 or later, the egress allowlist `allowedEgressHosts` accepts a `$packageManagers` entry that covers the sites of common package managers, such as npm and PyPI:

```json
[
  { "host": "$packageManagers", "surfaces": ["claude", "code"] }
]
```

To see every host behind that name, she adds the entry in the in-app configuration window (**Capabilities**, then **Package managers** under **Allowed egress hosts**) and opens the **Egress** section. One host needs attention: `github.com` is included. A shell command can therefore send data to GitHub as well as download from it, and it can do so with any account's credentials.